Earning an eval cycle is the bar that a Claude API cost lever has to clear before anyone tests it. The eval cycle means running the change against the project's quality evaluation, which costs real API money and effort. A lever qualifies only when two things hold: its savings ceiling, the most it could save, is more than a small fraction of the bill, and that ceiling would repay the approved runs and the work of validation. On any given workload, most levers fail to earn a place.